A marketing dashboard built in minutes and linked to a user's actual accounts is one example of what Tasklet agents can generate on request. The agent produces a live, interactive web application with working UI instead of static output, using Claude's code generation, and Tasklet CEO Andrew Lee said this wasn't possible with earlier models. The feature is called Instant Apps. Together with computer use, it was where Lee saw the biggest lead for Claude's latest models at a time when Tasklet ran Claude Sonnet 4.6 and Claude Opus 4.6.